**Why a subagent's MCP server was skipped with a warning**

When Claude Code skips an MCP server declared in a subagent's `mcpServers` frontmatter and displays a warning listing blocked servers by name, a session-level MCP restriction stopped it. Declaring a server in a subagent file doesn't exempt it from the limits on the main session. Check whether the session uses `--strict-mcp-config` or `--bare`, whether enterprise managed MCP configuration is in place, and whether an `allowedMcpServers` or `deniedMcpServers` policy excludes the server.